Claude Tag users in Slack recover from an Inference hooks denial, a block by the Claude Enterprise organization's AI security server, in two ordered steps. First, they edit the denied message, or delete it if it is a reply. Second, they send this on its own where Claude was answering, in that thread or at the channel's top level:

```
@Claude !restart
```

The order matters because the new session rereads the messages still in Slack.